A busy deputy general counsel at a software company wants each contract issue laid out the same way, so she can see the mismatch and the remedy at a glance. The playbook comparison in the vendor-ai-review skill, part of the ai-governance-legal plugin in Anthropic's claude-for-legal repository, uses one format per term:

```
[Term name]
🟢 / 🟡 / 🟠 / 🔴
Vendor says:
Our position:
Gap:
Proposed fix:
```

The colored symbol is the severity rating. "Vendor says" summarizes what the contract actually says. "Our position" comes from the team's playbook in `~/.claude/plugins/config/claude-for-legal/ai-governance-legal/CLAUDE.md`. "Gap" gives the specific delta, or "Aligned" when there is none. "Proposed fix" holds specific redline language, or "escalate — outside fallback" when the vendor's term falls beyond what the playbook accepts.